A games studio builds an internal Slack dashboard and finds a puzzle: a spin-off channel for a physics bug uses the same instructions as the engine team's channel, but a different model.

The Claude Tag API (beta, Claude Enterprise organizations only) explains this through code channels. A code channel is a Slack channel started from another channel, called its parent. Settings normally pass from the organization's Slack defaults to the workspace to the channel. While the parent is a public channel in the same workspace, it sits as an extra level between the code channel and the workspace.

That level hands down only two settings: `instructions` and `environment_id`. The model does not come from the parent, which accounts for the mismatch. If the studio wants matching models, it sets `model` on the code channel itself through Update Slack Channel.